**Q: If I submit requests through Anthropic's Batch API, do I lose the price break from prompt caching? I'm grading thousands of essays against one long rubric.**

You keep it. On the Claude API, the Batch API discount and the prompt caching discount can be combined, so both take effect when a workload uses the two features together. Prompt caching lowers the cost of repeated context, which in your case is the rubric. The Batch API is meant for tasks that aren't time-sensitive. Used together, they save significantly compared with standard API calls. When you estimate the total, look up the cache read price for the model you use, because it differs by model. One exception applies: Claude Managed Agents sessions have no batch mode, so the Batch API discount doesn't apply to them.